**My team has standardized on Claude Managed Agents. I heard that the commerce blueprint only works with raw Messages API calls. True?**

That's mistaken. Claude for commerce, the open-source blueprint for a shopping agent and a merchant agent, has a working implementation of each agent on three runtimes: the Messages API, the Claude Agent SDK, and Claude Managed Agents. It also comes with runnable examples for retail, travel, telecom, and entertainment, and with a Claude Code plugin that scaffolds the same design against your own systems. Go to github.com/anthropics/commerce-agents on GitHub for the code, the setup instructions, and the safety documentation. Plan on forking and adapting it, since it is a reference implementation and not a supported product or hosted service.